An administrator at a game studio added a launch script to the folder that holds his other session scripts, but the script never runs. A colleague had earlier started the runner with a flag that points at an older wrapper under `/etc/claude`.

The studio uses Claude Code self-hosted environments, a public beta on Team and Enterprise plans in which a runner process executes cloud sessions on your own infrastructure. Two mechanisms can replace the runner's launch of Claude Code. The `command` lifecycle hook suits teams that want all customization in one hooks directory. The `--exec-path` flag suits a wrapper that lives somewhere else.

When both are present, `--exec-path` takes precedence and the `command` hook is ignored, which explains the symptom. To make the hook run, he starts the runner without `--exec-path`. If the team prefers the existing wrapper, he keeps the flag and moves his setup into that wrapper.